**Q: After a site visit I've got photos and rough notes. If Claude turns those into a quote, will it send the thing to my client before I've checked the price?**

No, it waits for you. The `proposal-builder` skill in the Small Business plugin for Claude turns your notes, photos, or an RFP (request for proposal) into a priced proposal, and it sends the proposal for signature only once you approve.

Its default tools include Docusign, Canva, Gmail, Google Drive, Microsoft 365, Intuit QuickBooks, Xero, Stripe and Zoom. The plugin requires a Pro, Max, Ultra, Team, or Enterprise plan, and you can run the skill by typing `/` in the chat bar and selecting it.